After an update, a report-drafting service for an insurance broker began failing with HTTP 400 on its Amazon Bedrock deployment of Haiku 4.5. The only change was one new line on the `save_report` tool, added so that long report bodies would appear on screen while Claude wrote them:

```json
"eager_input_streaming": true
```

That field streams tool-input fragments as they are generated, without the default buffering. Amazon Bedrock supports it, but older Bedrock deployments have returned 400 on it. The affected models are Opus 4.5, Opus 4.6, Sonnet 4.0, Sonnet 4.5 and Haiku 4.5.

The fix is to drop `eager_input_streaming` from the tool definition on a deployment that answers with this error. The tool then falls back to the default behavior, in which the API buffers and validates each parameter before emitting any `input_json_delta` event for it.